**Curious why a test case failed?**

Opening that transcript would undermine the result. When a Claude-powered app is tuned against an eval, a gain on cases that shaped the edits may be nothing more than overfitting, and only cases that never informed a change can show otherwise. Failure analysis therefore draws on train cases alone, and the reported number is taken from cases that nobody read. Those unread cases are the held-out test split.